**Brainlabs' brand skill**

The brand skill is one of the Claude skills, or custom extensions of Claude's capabilities, that the media agency Brainlabs has invested in heavily. It produces presentation decks, social graphics and one-pagers. According to Anthropic's case study of the agency's Claude Cowork rollout, these outputs stay on-brand without a designer in the loop. The skill is part of a library of roughly 400 skills that Brainlabs employees authored in four weeks.